# Timeline: two clocks in one turn on `claude-sonnet-5-6`

Two clocks run when a Claude API request enables Resumable Messages (beta). The server timeout limits how long the API works on a single request. The token lifetime limits how long the caller can wait before resuming. This illustrative turn shows both.

**09:00.** The client sends the beta header `resumption-2026-10-08` and shortens the timeout from its 60-minute default with a top-level field, which takes an integer from 15 to 60:

```json
{
  "model": "claude-sonnet-5-6",
  "server_timeout_minutes": 20
}
```

The fragment omits the rest of the request.

**09:19.** A 200 response arrives with `stop_reason: "server_timeout"`. Ending a little early is possible, since the stop can come before the configured value. A `timeout_error` response would have appeared only if there had been no new output or the API couldn't stop cleanly.

**09:19, second clock.** This response carries a resumption token, which expires 24 hours after the response that returned it, at 09:19 the next day. An `available_on_other_model` token is far shorter-lived and expires after 5 minutes.

**14:00.** The client resumes, handling the stop exactly as it would a `max_tokens` stop. It sets `server_timeout_minutes` to 45, raises `max_tokens` and supplies fresh authorization tokens in `mcp_servers`. All three changes are permitted on a resuming request. So are changes to `stream`, `service_tier`, `thread` and `cache_control`, with one exception: the top-level `cache_control` value can't change on a thread continue request.

Had the client waited until 10:00 the following morning, the token from 09:19 would already have expired.